**Limiting a Claude for Government usage report to certain products, models, or members**

An empty result from the Analytics API (beta) may come from a typo, because a wrongly spelled model name or member ID raises no error and simply matches nothing. Members are selected by their `user_id` from a response, up to 100 of them, through `actor_ids[]`. Models use the names that responses show, also up to 100, through `models[]`. Claude Desktop, Claude Code, and Claude for Microsoft 365 are selected with `desktop`, `claude_code`, and `m365` through `products[]`.

```
actor_ids[]=usr_00000000-0000-0000-0000-000000000000&products[]=m365
```